**The `anthropic[google_cloud]` install**

`anthropic[google_cloud]` is the Anthropic Python SDK together with its Google Cloud extra. It is the install for calling Claude Models on Google Cloud (Anthropic managed) from Python. On this service Anthropic operates the Claude API and Google Cloud handles access through your Google credentials. Calling it from Python requires Python 3.10 or later.

```bash
pip install -U "anthropic[google_cloud]"
```

Once the install finishes, your code imports the `AnthropicGoogleCloud` client from `anthropic`.